**Q: What's the way to switch off Claude Code's usage metrics and survey prompts for the whole fleet, without asking each developer to set something?**

Set an environment variable centrally through the `env` key of Claude Code managed settings. Giving `CLAUDE_CODE_DISABLE_NONESSENTIAL_TRAFFIC` the value `1` turns off Anthropic-bound usage metrics, error reports, and surveys on every device:

```json
{
  "env": {
    "CLAUDE_CODE_DISABLE_NONESSENTIAL_TRAFFIC": "1"
  }
}
```

That single variable covers all three categories. Per-category variables also exist if you'd rather address the categories individually. You can deliver managed settings from the Claude admin console, your MDM system, or a file on disk.